`/v1/organizations/analytics/usage` and `/v1/organizations/analytics/cost` are the paths of Claude Platform's Usage and Cost Analytics API, which is in beta. Both are called with `GET`. The usage path answers with token counts and request counts, and the cost path answers with cost in USD. Each one reports the organization's historical data, broken down by whichever dimensions the caller picks, such as model, workspace or API key.